**The `refusal` stop reason in the Claude API**

`refusal` is the value that `stop_reason` takes when Claude declines a request. The Claude API delivers it as a successful 200 response, so no error is raised. If the refusal arrives before the model has produced any output, the `content` array holds nothing. The relevant fields then look like this:

```json
{
  "stop_reason": "refusal",
  "content": []
}
```

Application code should test `stop_reason` first and read `content` afterward. Refusal handling is stable on the Claude API, Amazon Bedrock, Claude Platform on AWS, Claude Models on Google Cloud, and Microsoft Foundry.